Dana, who comes from Java, named her plugin `CodeReviewHelper` and listed it in her company's marketplace. She wants the catalog to sync to claude.ai as well, and the Claude Code validator flags the name.

Running `claude plugin validate .` from the marketplace directory shows this warning under `plugins[N] plugin.json → name`:

```text
Plugin name "<name>" is not kebab-case
```

Kebab-case here means lowercase letters, digits, and hyphens. The message is only a warning, and uppercase letters are allowed by the general rule for a `plugin@marketplace` id. The stricter form matters because the claude.ai marketplace sync requires it. Dana should rename the plugin to something like `code-review-helper`, then validate again to see that the warning has disappeared.